**How long should a Skills document request take?**

*My PowerPoint request has been running over a minute. Normal? What about Excel and PDF?*

A minute or more is normal for PowerPoint. Generating documents with Claude Skills (beta on the Claude API) involves code execution and file creation, which take time. The Claude Cookbook Skills tutorial of October 14, 2025 reported these observed times:

- Excel files with charts and formatting took about 2 minutes.
- Simple 2-slide PowerPoint presentations with charts took about 1-2 minutes.
- Simple PDF documents took about 40-60 seconds.

Those timings were observations on fairly small outputs, and very complex documents may take longer. If your deck is much bigger than two slides, allow for more time than the 1-2 minutes listed.